Two teams at an insurance software company handle declined requests differently. The claims-summary team wrote its own code that resends a refused Claude API request to another model. The agent-training team uses server-side fallback. Both send long, cached conversations, and the first team asks whether it is missing a saving.

The saving is fallback credit. Because prompt caches belong to one model, a retry writes the conversation to the fallback model's cache, and the credit bills the part that was already cached at the read price instead.

How it is redeemed depends on who writes the retry. The claims-summary team writes its own, so it has to send the token from the refusal along with the retried request. The agent-training team has nothing to add, since server-side fallback applies the credit for it. Client-side fallback applies the credit as well.